**I assumed a subagent's domain lists override the coordinator's, the way a child config usually does. How does Claude Managed Agents really combine them?**

Nothing overrides. For a roster agent's `web_search` and `web_fetch` calls in a multiagent session (beta), `allowed_domains` lists are intersected and `blocked_domains` lists are unioned across the agent itself, every agent that called it, and the coordinator's current lists.

Take a coordinator that allows `example.com` and `example.org`, and a subagent that allows `example.org` and `example.net`. The subagent can reach only `example.org`. Blocks accumulate instead: if the coordinator blocks `example.com` and the subagent blocks `example.net`, the subagent can reach neither, so a domain blocked at any level stays blocked. An empty intersection of allow-lists makes every call fail with `url_not_allowed`.